**Do not discard messages just because they are empty**

An ingestion job that drops empty messages from Claude Enterprise local session transcripts loses records that the Compliance API returns on purpose. An empty `content` array can stand for a turn that exists but cannot be shown, and `provenance.reason` says why. Known reasons include `oversize` (one message exceeded the per-message size bound), `retention_elapsed`, `client_aborted`, `not_captured` and the reserved `cmek_key_revoked`. Unfamiliar reasons or provenance types should be tolerated instead of rejected. The `provenance.type` on these empty records is `content_unavailable`.